# Design note: shell, browser and desktop toolsets in the Anthropic TypeScript SDK

The beta toolsets in the Anthropic TypeScript SDK differ in what they control and in how they are customized.

**Shell and files.** `betaAgentToolset20260401(ctx)`, in the Node-only module `@anthropic-ai/sdk/tools/agent-toolset/node`, supplies the standard `agent_toolset_20260401` tools: `bash`, `read`, `write`, `edit`, `glob` and `grep`. They are `BetaRunnableTool` objects, which is the shape `client.beta.messages.toolRunner` takes. Customization is array manipulation:

```ts
const fewer = betaAgentToolset20260401(ctx).filter((t) => t.name !== 'grep');
const more = [...betaAgentToolset20260401(ctx), myCustomTool]; // any BetaRunnableTool
```

The same module exports the single factories `betaBashTool`, `betaReadTool`, `betaWriteTool`, `betaEditTool`, `betaGlobTool` and `betaGrepTool`. Because these tools act directly on the host's shell and files, the design must place them in a container or other isolation boundary under your control.

**Browser and desktop.** These are used through inheritance. A subclass of `BetaAbstractBrowserToolset20260801` drives a real browser, and a subclass of `BetaAbstractComputerToolset20260801` drives a desktop.

**Error reporting.** A tool's `run` can throw `ToolError` from `@anthropic-ai/sdk/resources/beta/messages`. The tool runner catches it and sends the content to the model with `is_error: true`. A string suits a validation failure, as in `throw new ToolError('Invalid input: URL must start with https://')`. An array of content blocks suits a failure that is easier to show:

```ts
throw new ToolError([
  { type: 'text', text: 'Failed to capture the page' },
  { type: 'image', source: { type: 'base64', data: errorScreenshot, media_type: 'image/png' } },
]);
```

From a browser or computer toolset, the image block in that error would not be sent, because only text blocks of a `ToolError` go out from those two.